The chance that a drug's true effect exceeds zero, falls under half the phase 2 estimate, or (if known) lies below the effect the sample size was powered for is part of a minimum metric set. So are overall PTS, meaning probability of success, with a 95% Monte Carlo interval, efficacy-only PTS, operational failure probability, conditional power at point estimates, each primary or co-primary endpoint's true placebo-adjusted effect (median, 95% interval), the observed effect given success, the reference-class base rate and any reported second-trial or head-to-head probability. The Clinical Trial Forecast skill's `sim_finalize` prompt collects them in `summary_stats.json`.